Aisha co-owns a physiotherapy practice and must persuade her partner to spend time on a change to how they follow up with enquiries. Her partner always asks two things: what evidence supports it, and how much it is worth.

The output template of the growth-pulse skill, from Anthropic's Small Business plugin, builds both answers into each recommendation. Under "Do these three things", an item has this shape:

```
1. **<Action>** — <why, citing the number> · <what it's worth>
```

So each item names an action, explains why by citing the number, and states its worth. In the template's made-up example, the action "Fix quote-stage follow-up" cites 56 quoted deals that went nowhere and estimates that recovering a quarter of them, at an average deal of USD 740, is worth ~USD 10,000.